Mark Pike, a product lawyer on Anthropic's legal team, built the vintage payphone that sat on his desk as of December 2025, even though he doesn't know how to code. Tapping a "legal challenge coin" against the phone makes it ring. An AI bot then answers, figures out what the caller needs and routes that person to the right attorney. Pike described his method this way: "I partner with Claude to tackle certain projects that involve coding, but I am not the one coding. I'm just very good at troubleshooting."